**Old habit: I'd set `response_type=token` and `scope=offline_access` to get tokens straight back. Does Claude Platform OAuth go along with that for a billing connection?**

Both values need to change. A pushed authorization request (PAR) in Claude Platform OAuth (beta) sets `response_type` to `code`, and you exchange the resulting code at the token endpoint. For `scope`, send `billing:attribution` or `billing:attribution offline_access`. Adding `offline_access` also gets your app a refresh token, but on a billing connection it can't be sent alone.

```json
{
  "response_type": "code",
  "scope": "billing:attribution offline_access",
  "redirect_uri": "https://app.example.com/callback"
}
```

The `redirect_uri` must exactly match a URI registered on your app and can be up to 2,048 characters. This excerpt omits the client authentication parameters and the other PAR fields, which the request also needs.